**Email domains that the parent organization has not verified (Claude API)**

When an email address has a domain that does not appear among the verified domains of the organization's parent organization, the organization Invites resource of Anthropic's Claude API reports an error with HTTP status 400. It is one of four documented errors for the resource, and its code is `cannot_invite_emails_with_unverified_domains`.